An MCP (Model Context Protocol) client's redirect URIs can face extra constraints at certain authorization servers, namely those supporting OpenID Connect (OIDC) together with Dynamic Client Registration, the registration mechanism MCP deprecated as of version `2026-07-28`. Such servers may apply these constraints according to what kind of application the client declares itself to be. The declaration is made in a parameter from OpenID Connect Dynamic Client Registration 1.0, called `application_type`.